A platform engineer at a small software company has three chores on her list. She needs configuration written for a gateway, she wants to compare the amounts set aside for requests with what each app is allowed to spend, and she wants to capture traffic from a local tool server. She wonders whether one add-on for Claude covers all three.

RelayOrb, a plugin listed in the Claude marketplace, is described as doing these jobs. Its listing says it can "Generate RelayOrb gateway configurations, check request reservations against app budgets, and set up local MCP recording." Those three functions line up with her three chores: gateway configuration, a check of reservations against budgets, and recording of a local MCP server. To get the plugin, she goes to claude.com/marketplace/plugins/relayorb and uses the "Add to Claude" link, which opens in a new tab.